An endpoint that cannot be reached publicly is one common reason a Zoom webhook stays silent. Failing verification is another, and a third is having the wrong event subscription or the wrong app/account. The Zoom plugin's team-chat skill, in the anthropics/knowledge-work-plugins GitHub repository of Claude plugins, records these causes in its error-codes reference under Webhook Errors, in the entry "No events received".